Did the process drift, do the defects cluster, do they line up with a maintenance event, and has this happened before? In Claude for Manufacturing these questions are answered by computation: statistical process control (SPC) drift, clustering, maintenance correlation and recurrence. Clustering is examined across five groupings, namely lot, shift, operator, machine and tool change. Together they make up the computed pattern checks of the root-cause-capa skill.